Helen designs a note-taking app for Zoom meetings, and testers complain that signing in throws them out of the call into a separate browser window. She asks her developer whether that detour is necessary.

According to the zoom-apps-sdk skill in the Zoom plugin (anthropics/knowledge-work-plugins), it mostly is not. The skill prefers In-Client OAuth, authorization performed inside the Zoom client, over web OAuth for user experience. Calling `zoomSdk.authorize()` keeps the user in Zoom with no browser redirect. The web redirect is needed only for the initial install from the Zoom Marketplace.

The skill adds one rule that applies regardless: always implement PKCE, which pairs a `code_verifier` with a `code_challenge`. Helen's developer can start from the skill's example file `examples/in-client-oauth.md`, which covers In-Client OAuth with PKCE.